Once a lot closes, an antiques-auction watcher should stop acting on the site. Its developer currently returns the string "auction over" as if it were a normal result, which is a workaround and not a real refusal.

The browser toolset in the Claude Python and TypeScript SDKs, currently in beta, has a direct way to refuse a call. Subclass the driver, the class that operates your browser, and override `execute`, the method that wraps every member call such as `navigate` or `find`. Test your condition there. When the lot has closed, raise `ToolError` in Python, or throw `ToolError` in TypeScript. Otherwise call the parent's `execute` and return its result.

Code placed before the parent call runs after the URL policy, the file policy, and `confirm`. Overriding `execute` also makes the SDK count all members as implemented, so disable those your driver lacks with `configs`.